Between site visits, a roofing contractor named Sam has ten minutes to look over suggested fixes to a deal record. He wants to verify each one against his inbox without guessing where it came from.

The deal cleanup checklist in `crm-autopilot`, a skill in Anthropic's small-business plugin, fixes the format of the results. Claude presents findings as a numbered list, and each item shows three things:

- What was flagged
- The evidence, given as email subject and date, or meeting title and date
- The proposed action, or "flag only" for stage changes

Claude then asks for approval, either item by item or in bulk, and writes only what's approved. Sam can look up a cited email by its subject and date, accept items 1 and 3 alone, or approve the whole list at once.